From around 30% to roughly 80%: that was the change in grading accuracy, measured against expert-reviewed benchmarks on rubric-based scoring, after several months of iterative prompt refinement and evaluation design. The work took place in meetings held once or twice a week between Anthropic and the education nonprofit Pratham. Their aim was to calibrate each stage of the pipeline behind Pratham's Anytime Testing Machine, which uses Claude to grade practice exams.